**Q: This is my first integration, and I'm trying to plan the first month after close. What does the corporate-legal plugin's standard workplan expect the legal team to handle in its Day 30 phase?**

The integration-management skill in Anthropic's claude-for-legal repository generates six Day 30 items that legal owns. The one critical item is the initial push on Required Consents, the consents named in the purchase agreement's schedule: contact all counterparties and document the outreach.

Four items are high priority: recording IP assignments for patents and trademarks at the USPTO, recording trademark assignments, completing the tier 1 and tier 2 contract assignment analysis as part of material contract review, and giving final confirmation of the insurance tail policy. Copyright assignment filing is medium priority.